# Widening what a sandboxed command can reach in Claude Code

With Bash sandboxing on, Claude Code allows shell commands a default set of folders and hosts, where a host means a website or server. A program that needs something beyond that set can fail. One example is a tool that stores its cache or build output outside the folder where Claude Code was started: it can fail at its first write there.

## Folders

Extra writable folders go in `sandbox.filesystem.allowWrite` in `~/.claude/settings.json`:

```json
{
  "sandbox": {
    "filesystem": {
      "allowWrite": ["~/.cache/my-tool", "/tmp/build"]
    }
  }
}
```

Linux and WSL2 require each folder to exist before it is listed; otherwise writes to it fail with `Read-only file system`. An allowed folder should stay off `$PATH` and away from shell startup files such as `~/.bashrc`, because a program that a command writes there could later run outside the sandbox.

## Hosts

Network access can be granted on the spot or in advance. In the Manual permission mode, an attempt to connect to a host that isn't allowed can raise the **Network request outside of sandbox** prompt, and answering **Yes** allows that host for the session. To grant access ahead of time, list host names in `sandbox.network.allowedDomains` in the same settings file:

```json
{
  "sandbox": {
    "network": {
      "allowedDomains": ["example.com", "*.example.com"]
    }
  }
}
```

The entry `example.com` matches that one host only, while `*.example.com` covers subdomains like `www.example.com`. Whichever route you take, an allowed host can be sent anything that a command reads, which is why broad hosts such as `github.com` are best left off.